A museum educator's script runs with no errors, yet one slide's heading sits jammed in the top-left corner and a painting appears as a tiny square.

Both symptoms are described in the pptx skill in Anthropic's anthropics/skills repository. In pptxgenjs, placeholders (named regions defined on a layout) are filled by name. Add the slide with `addSlide({ masterName, sectionTitle })`, then call:

```js
slide.addText("…", { placeholder: "title" });
```

No position, size or color is passed, since the placeholder's own options win. A misspelt name fails silently: a wrong `placeholder` gives a stray text box at 0,0, and a wrong `masterName` gives the blank layout. The educator should check the heading's spelling first.

Only `title`, `body` and `chart` placeholders fill by name alone. `addImage({ placeholder })` takes the placeholder's x and y but not its size, producing a 1" × 1" picture. Passing `w` and `h` fixes the painting.